**`inferenceModels[].prefer1m` and `modelPrefer1mContext` in Claude Desktop**

`inferenceModels[].prefer1m` and `modelPrefer1mContext` are Claude Desktop managed settings that express a preference for 1M context. Their effect changed in v2.31226.0 (2026-10-08). From that release, they showed one model picker entry for each model that offers 1M and has the preference, and they started that model's new sessions at 1M, whichever entry a user had picked. In earlier releases the settings did less: they only moved the starting selection of the first model.